# Decision guide: handling errors from Update Bundle Repositories

Update Bundle Repositories is the Claude API beta endpoint that replaces the GitHub repositories a Claude Tag Bundle grants Claude write or read-only access to. An error handler for it can branch first on HTTP status and then on the code found at `error.details.error_code` in the response body.

**Is the status 403?** The code is one of these, unless the response is a general HTTP error:

- `api_key_scope_missing`
- `claude_tag_writes_not_enabled`
- `compliance_configuration_restricted`
- `organization_level_scoped_api_key_required`
- `remote_sessions_not_enabled`

**Is the status 409?** The endpoint's code for that status is `slack_channel_set_up_settings_conflict`.

**Is the status 400?** Three questions narrow it down.

1. *Is the Bundle managed in claude.ai?* Some Bundles are, and updating one through this endpoint returns 400.
2. *Does the code concern a name that the request added?* An entry that a list does not already hold must be available to the organization. `repository_not_available` means that the added entry names nothing available, so check the entry and the organization's access. `repository_renamed` means that the entry is a former name of an available repository, so send the current name. The other codes about the lists are `repository_limit_exceeded`, `repository_read_only` and `repository_writable`.
3. *Is it one of the remaining 400 codes?* These are `bundle_attachment_not_supported`, `bundle_on_call`, `cmek_not_ruled_out` and `cmek_operation_unsupported`. Log the code together with the Bundle's identifier.

**Does the response match none of these?** Any method of the API can also return the general HTTP errors, so the handler needs a default branch that does not depend on one of the endpoint's own codes being present.